Mistaking early traction for product-market fit typically goes along with two habits, according to Anthropic's Founder's Playbook: starting to track data only after launch, and choosing metrics that assess what works while failing to surface what doesn't. The remedy it offers is a matter of timing. With Claude's help, the founder fixes Day 7 and Day 30 targets, activation criteria and retention benchmarks before any user arrives. The Playbook describes this step as building a measurement framework before launch.